**Saying "bill the customer" without saying which one**

Suppose your app calls the Claude API as its operator service account and marks the request `bill_to: "user_profile"`, using Claude Platform's linked billing beta. The customer must also be identified, by putting their user profile ID in the `anthropic-user-profile-id` header. Leave it out, and the response is a 400 whose code is `user_profile_required`. Requests sent with a customer's access token are the exception and can go without that header.